A technical writer hears a colleague praise the numbered follow-ups that appear after each of Claude's answers. The colleague works in a terminal. The writer has the same plugin but works on a different surface, sees nothing above her input box, and suspects a broken install.

An empty space there is the documented behavior of the next-steps plugin from the anthropics/claude-plugins-community repository. Its README says: "Suggestions draw in the terminal. Other surfaces show nothing." The list of up to three next prompts is therefore a terminal feature, and neither of the plugin's two options, `minAnswerChars` and `suggestSkills`, concerns where it draws.

To see the suggestions, the writer needs to work in the terminal. If they are missing there as well, she should note that the repository is deprecated and that plugins installed from it may stop loading.